# Style guide: hints to print beside Claude API errors in an internal tool

An internal command-line tool that calls the Claude API should add a one-line hint under each raw error. A useful hint names the likely causes and the next action. The wording below covers four non-retryable statuses.

**403 `permission_error`**
Hint: "Review the organization's access and workspace settings in the Console." Print the API's own message above the hint.

**404 `not_found_error`**
Hint: "Check the model ID for a typo, then check whether it is retired, whether it is available to this organization, and whether the endpoint is valid." A hint that mentions only spelling misleads someone whose ID is correct but retired.

**413 `request_too_large`**
Hint: "Make the input smaller: truncate the conversation history, compress or resize images, or split large documents into chunks." Avoid "try again later", because an unchanged request stays too large.

**400 `invalid_request_error`**
This status has many causes, so offer a short list of parameter checks:

- Is `max_tokens` higher than the model's limit?
- With extended thinking, is `budget_tokens` below `max_tokens`? An equal or larger budget is rejected.
- Does every tool definition have a valid schema? An invalid one causes the request to be refused.

The second check needs a caveat in the tool's help text. Claude Opus 5.6, Claude Sonnet 5.6, Claude Opus 5.5, Claude Opus 5, Fable 5/5.1/5.2, Opus 4.8 and Opus 4.7 return a 400 for `thinking: {type: "enabled", budget_tokens: N}` whatever N is. For those models the hint should recommend `thinking: {type: "adaptive"}` instead of a smaller budget.